Transport agnostic is a term used to describe the Model Context Protocol (MCP). It means that an MCP client and an MCP server are not bound to a single way of communicating and can use different communication methods to talk to each other. The client is the bridge inside your application server, and the server provides tools. This flexibility in how the two connect counts as one of MCP's key strengths.